**Q: Section 8 of the clinical-trial-protocol skill's FDA template. What goes in it?**

Section 8 is titled "Study Assessments and Procedures" in the FDA clinical protocol template that ships with the clinical-trial-protocol skill in anthropics/healthcare. Nothing is written directly beneath that heading, because the template instructs authors to place content under the relevant subheadings instead. The first of these is Section 8.1, Efficacy Assessments. There the author lists and describes every study procedure and evaluation performed to support the determination of efficacy, in line with the primary and secondary objectives that the protocol outlines.